The trade-study-report skill belongs to the Claude for Manufacturing plugin, published in the anthropics/claude-plugins-official repository on GitHub. It takes a filled-in trade study matrix, meaning a table of design options scored against weighted criteria, together with the analysis results behind those scores. From these it produces two things: a scored comparison of the options and a decision memo. Every score in its output is cited to the source it came from.